**How many tools does Gemini MCP have, and how are they named?**

The Gemini MCP plugin, which connects Claude to the Gemini digital-asset exchange, lists 19 tools on its page in the Claude plugin marketplace. Every tool name begins with the prefix `gemini_`. They fall into five areas: authentication status, market data, prediction markets, networks and assets, and account data. One example from each area:

```
gemini_auth_status
gemini_get_order_book
gemini_list_prediction_events
gemini_get_network
gemini_list_balances
```

Apart from `gemini_auth_status`, the names continue with either `get_` or `list_` after the prefix.